**Decision guide: which retrieval pattern, and how many databases?**

A team building on Claude Managed Agents, Anthropic's hosted agent loop and sandbox, has to decide how its agent finds data. The Claude Cookbook's MongoDB Atlas fraud-review recipe (June 2026) lifts four retrieval patterns into the agent's custom tools.

| The agent needs | Pattern | MongoDB stage |
|---|---|---|
| Semantic matches | Vector search | `$vectorSearch` |
| Keyword matches | Full-text search | `$search` |
| Both rankings combined | Hybrid, fused with reciprocal rank fusion (RRF) | `$rankFusion` |
| Relationships between records | Graph traversal | `$graphLookup` |

*Does each pattern need its own system?* It does not. All four run over the same documents, and those are the documents the agent reads, writes and saves its decisions to. The recipe uses one cluster, one query language and one `pymongo` connection from Python. Separate vector, keyword, graph and operational databases would each bring another integration and another credential, and every boundary between them is a spot where the agent's picture of the data can drift.

*Does hybrid search have a version condition?* It does. The native `$rankFusion` stage needs MongoDB 8.0 or later. As of the recipe's publication in June 2026, every current Atlas cluster was on 8.0 or later, including M0, so the condition held by default.

*Is a paid cluster necessary?* No. The free M0 tier runs all four patterns in the recipe. The remaining requirements are Python 3.11+, Anthropic API access, and the cluster's SRV connection string set as `MONGO_URI`.